**Who is accountable for an installed server**

Finding a package that is widely used, sensibly named, and easy to install tells you neither that it is safe nor that it is up to date. The places that distribute such packages accept nearly anything, which holds for npm, PyPI, NuGet, Docker Hub, and ghcr.io alike. Even a catalog that reviews its entries calls that review best-effort: it reduces risk but does not answer for the code you run. So when you pick a local Model Context Protocol (MCP) server, its presence in a registry or curated catalog should not be read as approval.